**Finding out why parsing failed**

Mei runs a nightly Ruby job that turns support emails into ticket records with Claude. Now and then a record is missing, and her log offers no hint about the cause.

Her requests use structured outputs in the Anthropic Ruby SDK, where `output_config` names a `BaseModel` class and the SDK parses the reply into it. Besides `message.parsed_output`, the parsed content is readable straight from the text block through `TextBlock#parsed`:

```ruby
text_block = message.content.grep(Anthropic::Models::TextBlock).last
result = text_block.parsed
```

On success, `result` is the parsed model instance. If parsing fails, `parsed` contains `{error: "error message"}` in its place. That gives Mei a message to write to her log. It also means her code cannot assume `parsed` always holds a ticket object, so she checks for the error form before saving anything.